**Do finished sessions clean up after themselves?**

A hobbyist runs a recipe-planning agent on Claude Managed Agents. It keeps chatting while a slow grocery price lookup runs. After weeks of testing, he assumes that the old conversations vanished when each chat ended.

They are still stored. Sessions are stateful resources, and a session's transcript persists until you delete it. To get rid of his test conversations, he has to delete them.

The feature behind the ongoing chat is async tools, a beta capability on select models, enabled with `async_tools` set to `{"type": "enabled"}` at session creation. Async tools in Claude Managed Agents are not eligible for zero data retention (ZDR). One exception exists: self-hosted Managed Agents under Legacy ZDR. This data handling applies to the `/v1/agents`, `/v1/sessions` and `/v1/environments` endpoints.